**Real data always beats synthetic data for evals, right?**

*I'd assume any eval of my Claude app built on production transcripts is better than a synthetic one, even if a retention policy makes us delete the transcripts later.*

That assumption fails when you can't keep the data. Production transcripts are the highest-fidelity input source, but an eval built on data you must delete is one you can't re-run next quarter. It is worse than a synthetic eval that you can re-run. Teams use evals to learn whether a change helped, such as a model migration, a prompt rewrite or a new tool, and a set that has vanished can't measure the next change. Check for forced deletion before you pull a sample from your logs.